**Design note: sharing one Claude prompt cache across many users**

*Goal.* A support assistant built on the Claude API serves many users with the same long instructions. One cached prefix should serve all of them. The cache matches exact bytes from the start of the prompt to a `cache_control` breakpoint, so per-user differences must stay out of that span.

*Tools.* All users receive the same tool list. Tool definitions occupy position 0 of the rendered prompt, so a Python call like `tools=build_tools(user)` that returns different sets would leave no cacheable prefix in common between users.

*System prompt.* It holds no session ID or user ID, since interpolating either yields one prefix per user. It also has no optional parts appended with `if flag: system += ...`. Three independent flags would allow eight combinations, each a separate prefix.

*Dynamic values.* Such patterns are called silent invalidators: they change the prefix bytes and cause misses. For each one found, the team relocates it after the last breakpoint, makes its output deterministic, or removes it if it serves no purpose.

*Breakpoints.* A request allows 4 at most. They may sit on tool definitions, system text blocks, or message blocks of type `text`, `image`, `tool_use`, `tool_result` or `document`. The shared prefix needs only one, on the last system block:

```json
"system": [
  {"type": "text", "text": "<shared support instructions>", "cache_control": {"type": "ephemeral"}}
]
```

*Routing.* All traffic for this assistant goes through one workspace. Cache scope is the workspace on the Claude API, Claude Platform on AWS and Microsoft Foundry, and the organization on Amazon Bedrock and Google Cloud. Entries never cross organizations. Dividing users between workspaces on the Claude API would create parallel entries and lower the hit rate even with a byte-identical prompt.